# Company Fundamentals and Account Data in Invezgo, Compared

The Invezgo connector for Claude offers two broad kinds of information: market data from the Indonesia Stock Exchange (IDX) and data from the user's own Invezgo account. This comparison sets one part of the market data, company fundamentals, beside the account data.

| | Fundamentals | Invezgo account data |
|---|---|---|
| Concerns | Companies listed in Indonesia | The signed-in user |
| Figures | Financial statements, key statistics and ratios | Portfolio, unrealized gain/loss, trade summary |
| Other records | Company profiles, IDX disclosures, news | Watchlists, trading journal |
| Calendar | Corporate actions: dividends, rights issues, stock splits | None listed |

Fundamentals describe a company regardless of who asks about it. Account data differs from person to person, and Invezgo's marketplace listing gives its purpose directly: reading it lets Claude analyze the user's actual positions. A user could, for example, ask which stocks are in the portfolio and then ask what the corporate action calendar shows for them.

Two conditions hold for both columns. The first is access: users sign in with OAuth, and they need an Invezgo account whose ADVANCE, PRIME, MAX or ELITE plan is active. The second is scope: all of the tools are read-only. By the listing's statement, the connector never places orders, never moves funds and never changes the account. It reads a watchlist or a trading journal without editing either one.